**Finding where a Claude Tag Bundle is attached in Slack**

To see which Slack channels and Slack workspaces a Claude Tag Bundle is attached to, a caller sends a GET request to `/v1/organizations/claude_tag/bundles/{bundle_id}/targets` in the beta organization API. The answer is limited to channels and workspaces owned by the organization, since an attachment to anything else has no Bundle Target, the object that represents an attachment. Entries are ordered by `created_at`, with the newest at the top. This endpoint is List Bundle Targets.